Interim results in Zoom Video SDK live transcription are messages of type `ZoomVideoSDKLiveTranscriptionOperationType_N`, a preliminary version of the transcribed speech. The Windows guide in the partner-built Zoom plugin, kept in the anthropics/knowledge-work-plugins repository, notes: "Interim results allow real-time display but may be revised." An app can show this text right away, with the caveat that its wording may change later.